**Q: I've shipped with the Zoom Video SDK before. I assume the Linux Meeting SDK is the same story: a JWT and I can read raw frames right away?**

No, both parts differ. The Zoom plugin's `meeting-sdk/linux` skill (in the anthropics/knowledge-work-plugins repository) says the Video SDK authenticates with a JWT only and offers direct raw data access. The Zoom Meeting SDK for Linux authenticates with a JWT plus an OBF or ZAK token for external meetings; those two tokens are obtained through the Zoom REST API. Raw audio and video also stay out of reach until the bot calls `StartRawRecording()`, which the skill marks as required. Platforms differ too: the skill lists the Meeting SDK (Linux) as Linux only, while it lists the Video SDK for Windows, macOS, iOS and Android.